Context editing's data handling profile on Claude Platform covers `/v1/messages` requests that include `context_management`, the field used to clear tool uses and thinking blocks from a conversation. Those requests are eligible for zero data retention (ZDR), although restrictions apply to Covered Models. For HIPAA, the status is not eligible. A developer comparing features should read the two statuses separately: ZDR eligibility comes with a Covered Models caveat, and HIPAA eligibility is absent. Context editing itself is in beta.